`/legal-clinic:customize`, a skill in the legal-clinic plugin from Anthropic's anthropics/claude-for-legal repository, presents a law school clinic's saved configuration, called the clinic profile, as a map of ten sections. In order, they are Clinic profile, Jurisdiction, Supervision style, Practice-area templates, Semester, Output safeguards, Seed documents, Outputs, Workflow and Integrations. Each is listed with a one-line summary of its current value before Claude asks what to adjust.